**Optional headers when listing Claude API models**

Someone building a request that lists the models available in the Claude API has two optional string headers to consider on `GET /v1/models`, the List Models endpoint. Neither is marked as required there, so a request may include one, both or neither of them. The header that carries a version string such as `2026-10-21` is `anthropic-version`, and the one that carries a workspace ID is `anthropic-workspace-id`.